**`enabled: false` opens the removal procedure**

`enabled` is the Claude Tag channel setting to change first when preparing a removal: find the channel's `slch_` ID, then set it to `false`. The C# and Go SDKs spell it `Enabled`. The step exists because the Claude Tag API (beta, Claude Enterprise organizations only) usually refuses to remove a channel where Claude is on. Under a restricted compliance configuration, such as zero data retention, the setting can't be changed, so finding the ID is enough and removal works with Claude on.